When a Claude Managed Agents session calls a custom tool, something on the client side has to execute the call and return the result. A Go application can hand that work to the SDK, which executes allowed calls, delivers each result to the session and handles its own reconnection. The helper that does this is the session tool runner, available in the beta namespace as `client.Beta.Sessions.Events.NewToolRunner`.